**Async tools and the quiet agent**

With async tools, an application built on the Claude API no longer has to finish a slow tool before replying to Claude's call. It replies immediately and delivers the tool's actual result later, once the work is done. The feature is meant for custom tools that take minutes, which otherwise leave the agent silent on every call. Check the other features your requests use before adopting it, because some have limits with async tools and some aren't available.